**We already have a commitment with Anthropic. Can it go toward CodeRabbit?**

Yes. CodeRabbit, the code review platform powered by Claude, is available through the Claude Marketplace, and an organization with an existing Anthropic commitment can apply that commitment to the purchase. The CodeRabbit page in the Marketplace has a "Request to buy" option. It also invites prospective buyers to get in touch with the line "Contact our team to find the right path for your organization."